Once a sale closes, an auction house's script deletes what it configured for Claude in Slack. One deletion fails with `503`, the repeat returns `404`, and the script raises an alarm that someone must clear by hand.

For most resources in the Claude Tag API, which is in beta and open only to Claude Enterprise organizations, the alarm is unnecessary: if a `DELETE` resent after a `503` returns `404`, the resource is already gone.

Credentials are the case to verify first. A credential gets another ID when a person replaces its secret in claude.ai, so a `404` on the old ID doesn't show that it was deleted. Before marking the job done, the script lists the credentials of the Claude Tag Bundle concerned and looks for one with the same name and hosts. A match shows the credential's current ID.